The inbox-manager skill belongs to Anthropic's Small Business plugin, published in the GitHub repository anthropics/knowledge-work-plugins. Its handoffs reference (`small-business/skills/inbox-manager/reference/handoffs.md`) calls the skill "the trigger surface for the rest of the plugin." The explanation it gives is that the inbox is where most business events first appear: a bill, a new lead, a scheduling request and a customer complaint all arrive as email before they exist anywhere else.